**Q: I lose whole afternoons in STAAD.Pro setting the same properties over and over and pulling numbers out of models. Could Claude take any of that off my plate?**

That kind of work is what the OpenSTAAD MCP Server from Bentley Systems Inc. is meant for. The plugin, listed in the Claude marketplace, lets Claude interact with your STAAD.Pro models and carry out time-consuming tasks. Bentley's listing names three examples: defining load cases, extracting data and setting properties repetitively. It adds "and more," so those three aren't the full range. Both chores you describe, repeated property setting and data extraction, are among the named tasks. You will need STAAD.Pro installed locally and running.